**Only 20 files come back from `GET /v1/files`**

*I have a few hundred files but the Claude API's file list shows 20. Bug?*

It isn't a bug. Twenty is the default page size of the List Files endpoint. The `limit` query parameter controls how many items each page holds, and it accepts values from `1` up to `1000`. With a few hundred files, one request with a high limit could return all of them:

```bash
curl "https://api.anthropic.com/v1/files?limit=1000" \
    -H 'anthropic-version: 2026-10-21' \
    -H "Authorization: Bearer $ANTHROPIC_API_KEY"
```

Beyond 1000 files you'll still need to follow the `next_page` cursor from the response. Note that `limit` can't be combined with the `ids[]` filter.